**Anti-pattern catalogue: four ways to misreport Claude spend**

Each entry concerns the Usage and Cost Analytics API, which serves token counts at `GET /v1/organizations/analytics/usage` and money at `GET /v1/organizations/analytics/cost`.

**The borrowed total.** An engineer presents the unfiltered figure as one application's cost. The reports span the organization and also count Claude Code and Console use. *Remedy:* compare the footprint with the code first. A model the application never calls, or a volume of an implausible order of magnitude, means other traffic may be mixed in, so reconcile against an estimate from the code.

**The trusted filter.** After adding `products[]=messages_api`, the engineer treats the smaller number as complete. The filter, which also takes `message_batches_api` and `managed_agents_api`, keeps only rows attributed to the products named. Rows carrying no product disappear, as does traffic attributed to some other product. *Remedy:* apply the filter on both endpoints, then set the result beside an unfiltered total.

**The hundredfold bill.** A dashboard prints `amount` with a dollar sign. The field is in cents, so a sum of 7300 is $73. *Remedy:* add the `amount` values and convert. The standard dollar profile repeats the grouping parameter as `group_by[]=model`, `group_by[]=cost_type` and `group_by[]=token_type`, over the same range as the token read.

**The single query.** A team assumes one request sees everything. On Claude Platform on AWS, a request covers the workspaces of one region only. *Remedy:* query each region that the code uses and add the results. A related gap has no query-side fix: on a seat-based Claude Enterprise plan, `/usage` and `/cost` both reflect usage credits alone, which anyone reading the figure should be told.